A Zoom Cobrowse SDK JSON Web Token (JWT) is signed with the SDK Secret, not the API Secret. The get-started guide in the Zoom plugin for Claude shows the signature as follows:

```javascript
HMACSHA256(
  base64UrlEncode(header) + '.' + base64UrlEncode(payload),
  ZOOM_SDK_SECRET
);
```

The guide marks one rule as critical: signing must happen server-side, so that the SDK Secret is protected.